Claude Design content is covered by a Claude Enterprise customer-managed encryption key (CMEK) according to where it lives. In conversations and in the **Artifacts** tab, it is encrypted with the organization's key. Data from the standalone Claude Design app at `claude.ai/design` might not be encrypted under that key. The standalone app is retired.